**Unreferenced tools that the check skips**

Adding or removing a plain tool invalidates the `thinking` blocks that Claude Fable 5.1 minted earlier in a conversation, because the preserved-thinking prefix check requires the content before each block, tools included, to be unchanged. One kind of tool escapes that comparison for a while: a tool that has been declared as deferred and that nothing has referenced yet. Once something references it, the exclusion ends. The setting that gives a tool this status on the Claude API is `defer_loading: true`.